Sampling the model between every step of a long tool sequence costs time and tokens. A script can run the steps serially or iterate over a list with no model sampling in between, and it can branch, for instance by fetching details only for records whose first result crossed a threshold. On the Claude API, having Claude write such a script and run it in a code execution container is called programmatic tool calling.